Planning or troubleshooting tool-based access to Zoom meetings, recordings, meeting assets or transcripts calls for details about which tools exist, what authentication is expected and which constraints are specific to MCP (Model Context Protocol). In the partner-built Zoom plugin found in the anthropics/knowledge-work-plugins GitHub repository, the preferred starting point is `design-mcp-workflow` or `setup-zoom-mcp`. From there the work moves on to the skill that covers the bundled Zoom MCP connectors, which is named `zoom-mcp` and carries the setting `user-invocable: false`.